**Could Access Transparency have been turned on by our encryption key setup?**

*We attached our own key for Claude last week and now Access Transparency is on. Nobody remembers enabling it.*

It could have been. Attaching a key through customer-managed encryption keys (CMEK) can turn on Access Transparency, either for your whole organization or for one workspace. CMEK is the optional feature in which Anthropic encrypts certain data at rest with a key held in your AWS KMS, Google Cloud KMS, or Azure Key Vault.

Check which scope applies to you, since the effect may reach the full organization. This is one of the commitments that come with CMEK, along with the rule that an attached key can't be removed or replaced.